Sofia and her clinic partner share an eviction case. Sofia's intake notes turned up a hearing date, and she is unsure whether her partner already logged it. She does not want to retype everything or create a second entry.

The legal-clinic plugin in Anthropic's claude-for-legal repository addresses both concerns through its `/deadlines` skill. When `/client-intake`, `/draft` or `/status` surfaces a deadline in its output, that skill is meant to hand it to `/deadlines` with the fields pre-populated; the student then confirms and adds it. Before any new entry goes in, `/deadlines` looks for an existing deadline with the same case_id, type and due_date. If it finds one, it flags the new entry as a likely duplicate and asks before adding. Should her partner have logged the same hearing already, Sofia would be asked first.